**Can I import package.json from Anthropic's TypeScript Vertex package?**

I want to import the package's own package.json from my code. Which release of the Vertex client lets me do that?

**Answer:** Version 1.2.0. That release of the Vertex SDK package, which lives at `packages/vertex-sdk` in the `anthropics/anthropic-sdk-typescript` repository, came out on 2026-12-09 and added support for importing package.json from each package. It was the only feature listed for 1.2.0. If you are upgrading from a 0.x version to get it, note that you will pass through 1.0.0 (2026-10-21), which added support for API version 2026-10-21 and was flagged as a breaking change.